**I'm new to auth and want people to sign in to my app without passwords using Descope. Which part of the Descope plugin for Claude should I be looking at, and what else can it set up?**

Look at the `descope-auth` skill, which integrates Descope authentication into applications. Passwordless authentication is one of its stated uses, with three methods named: OTP, Magic Link and Passkeys. The same skill is meant for implementing login, signup, OAuth, SSO or MFA. According to the plugin's listing in the Claude marketplace, `descope-auth` detects the framework that your application uses and provides targeted guidance.